Remote sessions (Cowork sessions in Anthropic-managed cloud environments) come back from the Compliance API newest first unless the caller asks for least recently active first. The activity ordering restricts the request. `organization_ids[]` is the only additional filter it permits, and each page must repeat `updated_at.gte` or `updated_at.gt`, with a first-page value no older than 30 days. On `GET /v1/compliance/apps/sessions/remote` the choice is made with `order_by`: `created_at` is the default, and `updated_at` selects the activity order.